**Q: A colleague told me subagents ignore CLAUDE.md, so I've been pasting our project rules into each one. Is that really necessary?**

Usually not. A non-fork subagent in Claude Code loads every level of the CLAUDE.md hierarchy that the main conversation loads. That includes `~/.claude/CLAUDE.md`, project rules, `CLAUDE.local.md`, managed policy files, and any `AGENTS.md` files loaded as project instructions.

Your colleague is right about some agents. The built-in Explore, Plan, and `web-fetch` agents skip these files at startup. A subagent whose definition sets `omitClaudeMd` loads only the managed policy files, or none at all when the definition comes from managed settings.